**Decision guide: should this Claude workload go through the Message Batches API?**

The Message Batches API (`POST /v1/messages/batches`) runs Messages API requests asynchronously rather than answering them on the spot. Four questions settle whether a workload belongs there.

*Can the answers wait?* Completion usually comes inside 1 hour, though a batch may take as long as 24 hours. If a person is watching a screen for the reply, use the regular Messages API. If the output feeds a report due tomorrow, batching works.

*Does cost matter?* Batched requests cost half the standard price. That 50% cut covers all token usage, so the larger the job, the more money it saves.

*Do the requests rely on images, tools or caching?* None of these rules batching out. Most Messages API features are supported in a batch, with vision, tools and caching among them.

*Do the requests use one of the excluded options?* A request placed in a batch can't set any of the following:

- `stream`
- `speed`
- `fallbacks`
- `max_tokens: 0`

Async tools are also unavailable, which means the wait tool and the `status` field on a `tool_result`. A request that truly depends on one of these has to be sent through the Messages API directly. One that merely inherited such a setting from shared code can have it removed and then join the batch.

A nightly job that describes product photos with `claude-opus-5-6` passes all four questions. A chat interface that shows text as it is generated fails two of them, because it needs immediate replies and it sets `stream`.